David Boyle, founder of Audience Strategies, credited Claude with an unexpected finding during research for the "State of Electronic Music" report. "Claude helped us uncover a previously unexplored therapeutic dimension of electronic music," he said. Claude had connected comments about neurodiverse communities gravitating toward electronic music with discussions of sound system experiences. The insight led to new research initiatives exploring how specific BPM ranges may create uniquely supportive environments for neurodiverse individuals.